A job that asks for 100 Safety Cases and receives three might conclude that it has read everything. In Anthropic's Safety Cases API (beta, under the Compliance API), that conclusion is unsafe: short pages and empty pages can arrive while more pages remain. The reliable end signal sits beside `data` in the response:

```json
{ "data": [], "next_page": null }
```

Until that second field is `null`, the job should pass its value back as `page` and keep reading. The field to check on every response is `next_page`.